**Q: I thought `construct_variables_names` in the synthetic test data notebook gave back a Python list. My loop is printing single characters. What's going on?**

The function returns one string, so looping over it goes character by character. In the Claude Cookbook notebook "Generate synthetic test data for your prompt template" (August 16, 2024), it collects the template's `{{variable}}` names and joins them with newlines:

```python
def extract_variables(prompt_template):
    pattern = r"{{([^}]+)}}"
    variables = re.findall(pattern, prompt_template)
    return set(variables)

def construct_variables_names(prompt_template):
    variables = extract_variables(prompt_template)
    return "\n".join(variables)
```

The result has one variable name per line. To iterate over the names themselves, call `extract_variables(prompt_template)`, which returns them as a set.